Claude Fable 5.2, the frontier model, attempted each of the 370 tasks in Anthropic's internal agentic-coding benchmark once at each of three effort levels: `low`, `medium` and `high`. Working alone, it scored 88.9% at `low` for $1.05 USD per attempt and 93.5% at `high` for $5.39 USD. Its single `medium` run, with 369 tasks scored, was compared with Claude Opus 5.5 at its default effort, which cost under two thirds as much per attempt.